**Glossary for builders of Claude customer support agents**

These terms apply to support chatbots that call the Claude API from any SDK language.

**Citations.** References that ground a response in the information provided to Claude. Together with fact-checking mechanisms, they are a way to reduce hallucination, meaning statements without support in that information.

**Competitor mention filter.** A guardrail that maintains brand focus by preventing the bot from mentioning any competitor's products or services.

**Cross-checking.** Verifying that the agent's responses agree with company policies and known facts.

**Embedding model.** A model that turns information into vector representations. Voyage AI by MongoDB offers such models.

**Jailbreak mitigation.** Methods, including harmlessness screens and input validation, that prevent users from exploiting model vulnerabilities to produce inappropriate content.

**Output consistency.** The property that Claude holds its style and stays in character. The application should protect it even when an interaction becomes long and complex.

**Real-time query.** A question whose answer depends on current data, such as an account balance or policy details. Embedding-based RAG is not sufficient for it.

**Retrieval Augmented Generation (RAG).** A technique that uses embeddings to fetch relevant information dynamically for the query at hand, so that each prompt does not have to carry all possible context.

**Tool use.** A Claude capability for taking actions and retrieving information dynamically: Claude specifies a tool and its arguments, and with client-side tools the application runs it. Tool use is the approach for giving accurate answers to real-time queries.